A manual update, in Mode 4 of the integration-management skill in Anthropic's corporate-legal plugin, is a change that the attorney describes to Claude in plain words. The skill gives Claude three tasks in response: update the relevant entry in the post-closing integration tracker, recalculate any downstream status, and show what changed. Its example of a recalculation concerns tier 1 consents, the Required Consents named in the purchase agreement schedule. If all of them are now obtained, Claude is to flag the purchase agreement obligation as met.